**SlickTrip: a travel price-watching plugin for Claude**

SlickTrip is a plugin listed in the Claude marketplace. It searches flights, hotels and seats, and it alerts the user the moment a price drops. According to its listing, the plugin watches travel prices so that a traveler does not have to keep refreshing a search.

Use of the plugin begins with an account. Connecting SlickTrip to Claude asks for a SlickTrip account, which is free and can be set up with Google, Apple or an email address. Once that connection is made, search, alerts and saved lists all work inside Claude.

The search side covers four kinds of request. A user can look for flights and hotels with live prices. A calendar view shows the cheapest days to travel a given route. For one specific flight, the plugin can look up which seats remain open. It can also read a trip that another person has shared with the user.

SlickTrip stops short of the sale. It does not sell tickets, and it takes no payment. When a user is ready to buy, SlickTrip lists the sellers that currently offer that flight itinerary or hotel stay, and then hands the user to the checkout run by the airline or the seller.